When a program built on the Python Agent SDK (`claude-agent-sdk`) cannot connect to Claude Code, the error it sees is `CLIConnectionError`. To treat that case differently from other SDK problems, put its `except` clause ahead of one for `ClaudeSDKError`. The order matters because `ClaudeSDKError` is the parent class and the base exception for all SDK errors.

```python
async def main():
    try:
        async for message in query(prompt="Summarize this project"):
            print(message)
    except CLIConnectionError:
        print("Could not connect to Claude Code")
    except ClaudeSDKError as e:
        print("Other SDK error:", e)
```